The Overstappen.nl plugin in the Claude marketplace lists a single tool, named `compare-energy`. No other tool appears under "Tools" on its marketplace page. The plugin itself is described in its listing as a way to compare Dutch energy contracts directly in the chat, including electricity and gas rates from major Dutch suppliers.